Every status report from a bike-share operator's import tool pastes in the whole log from line one, so by the fifth report Claude has received the first stations five times.

The import is an async tool call on the Claude API, and each report is a running late result: a `tool_result` sent after the first one, with `"status": "running"`. Its `content` should say that the work is still going and hold only output that hasn't been sent before. The job ID is the one thing that repeats. If an earlier update covered stations 1 to 40, the next one reads:

```json
{
  "type": "tool_result",
  "tool_use_id": "toolu_01",
  "content": "Job 7: still running. Stations 41 to 80 imported. Station 63 has no coordinates.",
  "status": "running"
}
```

The tool needs to track how much of the log it has already delivered.